Linear's Agent Platform and Claude Managed Agents have no wire format in common and no credentials in common. Something therefore has to turn an @mention in Linear into a `user.message` for the agent, and turn an idle session into a comment back in Linear, while keeping the keys for both sides. In the Linear quickstart of the anthropics/claude-quickstarts repository, that translator is called the bridge, and the setup guide says it is currently required.